The 1M token context window of Claude Opus 5.6 is served in full with no beta header. Messages API code that is migrating from Claude Opus 4.7 or Claude Opus 4.6 might still be sending a header for the large context window. Any such header should be removed as part of the move to Claude Opus 5.6.